**Cutting a customer off from all your apps in one step**

When a customer leaves entirely and no app of yours should bill them, one Claude Console action covers production and test apps together. Open the User profiles page and pick **Unlink** from the customer's row menu, or click into the profile and use **Unlink** at the top right. Because its reach is this wide, check first that you don't need a test app's connection. To end a single app's connection, use that app's **Overview** tab. Both controls belong to Linked billing in the Claude Platform OAuth beta.